The Gaps line closes the nine-line summary that the proposal-builder skill in Anthropic's Small Business plugin has Claude produce when extracting details about a customer's job. It reads:

```
Gaps:          <what is missing and would change the price>
```

The skill's discovery extraction reference singles this line out as "the one that protects the owner." The other lines, such as Customer, Wants, Constraints and Dates, describe the job, whereas Gaps describes what could go wrong.